**Upgrading from research preview comes before extra installs**

"Upgrading from research preview" is the guidance for people who already have a research preview MCP tunnel in claude.ai. Read it first if you plan to serve such a tunnel from several clusters or hosts in Claude Enterprise. The tunnel's page in claude.ai tells you whether it applies: a research preview tunnel shows a **Beta** badge, shows **Beta token**, or lacks a **Connect tokens** section.